Grace, a data analyst at a home goods brand, has only a customer's phone number and needs that person's past chats. She also wants to see which support figures she can query and who is on each team. She hopes to do it by asking Claude.

The brand's helpdesk is Richpanel, and the Richpanel AI connector in the Claude marketplace includes eleven lookup and analytics tools among its 21:

- `get_conversation`
- `get_customer_by_email_or_phone`
- `get_user`
- `get_available_metrics`
- `query_analytics`
- `list_ai_closure_candidates`
- `list_conversations`
- `list_tags`
- `list_teams`
- `list_users`
- `search_conversations_by_customer`

Judging by the names, `get_customer_by_email_or_phone` and `search_conversations_by_customer` fit her first task, `get_available_metrics` and `query_analytics` fit the figures, and `list_teams` and `list_users` fit the staffing question.